A pet-supply retailer wants a competitor-pricing report that gets checked and reworked automatically, and its developer needs the exact Python call. In Claude Managed Agents she defines an outcome, a deliverable that the harness grades against her rubric on each iteration. She calls `client.beta.sessions.events.send` with an event of type `user.define_outcome`. The `description` states the task. The `rubric` is an object with `"type": "text"` whose `content` is a string of criteria, and the optional `max_iterations` limits the rounds, here to 5. Because this job reads live prices, the agent also needs `web_search` and `web_fetch` enabled.

```python
STARTER_RUBRIC = """- Every claim cites a source URL
- Includes a summary table with one row per competitor
"""

client.beta.sessions.events.send(
    session_id=session.id,
    events=[{
        "type": "user.define_outcome",
        "description": "Write a competitor-pricing report as report.md",
        "rubric": {"type": "text", "content": STARTER_RUBRIC},
        "max_iterations": 5,
    }],
)
```